AI Fluency for Scientists is a course on Claude Academy, currently in beta. It is a structured program that teaches scientists how to approach their work in an AI-fluent way. The course has 40 lessons and takes about 3 hours in total. Finishing AI Fluency for Scientists does not earn a completion badge.